If the sandbox of a Claude Managed Agents (beta) session is taking a long time to start, one thing to check is how much expertise its agents were created with. Startup time rises as the session mounts more of these file-based resources. Trimming each agent to what its own task requires avoids the extra delay. The resources in question are skills, attached through the agent's `skills` array at creation.